Sending a prompt to Claude from PHP involves naming a model, listing the messages and setting a token maximum. In the Anthropic SDK for PHP these become the named arguments `model`, `messages` and `maxTokens`, the last one spelled in camelCase. They are passed to the `create` method on the `messages` property of an `Anthropic\Client`:

```php
use Anthropic\Client;
use Anthropic\Messages\Model;

$client = new Client(apiKey: getenv('ANTHROPIC_API_KEY') ?: 'my-anthropic-api-key');

$message = $client->messages->create(
  maxTokens: 1024,
  messages: [['role' => 'user', 'content' => 'Hello, Claude']],
  model: Model::CLAUDE_OPUS_5_6,
);
```